Anthropic's guidance on omitting `temperature`, `top_p`, and `top_k` from Claude API requests begins with a condition: it is for developers who need their output to carry the text watermark, Anthropic's mark on text from supported Claude models. The instruction concerns Claude Opus 4.6, Claude Sonnet 4.6, Claude Opus 4.5, Claude Sonnet 4.5, Claude Haiku 4.5, and Claude Opus 3 (model access on request). It applies whenever watermarked output is a requirement, because a non-default value might mean the watermark is absent.